**When a date shows as `45337`**

A date displayed as `45337`, or 30% displayed as `0.3`, is the result of adding a formula in openpyxl without saying how its result should look. No format is inferred for it, whether the result is a date, a percentage or money. Anthropic's xlsx skill therefore has Claude give each newly written formula an explicit `number_format` of its own.